**What Activate External Storage returns**

The Claude API's beta Activate External Storage method returns a `BetaExternalStorage` object, which describes a storage bucket in the organization's own cloud account that Anthropic writes inference data to. An example response with status 200 has nine top-level fields, and its `type` is `"external_storage"`:

```json
{
  "id": "estrg_01SDCCSbTxrXDpWc1phhtcfK",
  "created_at": "2024-10-30T23:58:27.427722Z",
  "display_name": "display_name",
  "provider_config": {
    "account_id": "111122223333",
    "bucket_name": "acme-safety-retention",
    "region": "us-east-1",
    "type": "aws"
  },
  "setup_template_version": "2",
  "status": {
    "type": "pending_configuration"
  },
  "type": "external_storage",
  "updated_at": "2024-10-30T23:58:27.427722Z",
  "user_profile_id": "uprof_01SDCCSbTxrXDpWc1phhtcfK"
}
```